**For our progress dashboard I'd like to extract a timestamp or sequence number from the Compliance API cursor. What's the format?**

There's no format to rely on. Cursor values in Anthropic's Compliance API Activity Feed are opaque strings, and clients must not parse them. A cursor marks your position in the feed. The supported handling is to persist it from one response and pass it on the next request.

In an incremental read, for example, you page until `has_more` is `false`, save `first_id` from that final response, and send it unchanged as `before_id` on the next run to get newer activities. Store the value as plain text, and drive your dashboard from data that your own pipeline records instead of from the cursor's contents.